**My employer has rights to the IP I create. How does the Claude for Financial Advisors contributor agreement deal with that?**

Section 4, Legal Entitlement, of the Individual Contributor License Agreement (CLA) v2.2 for Anthropic's Claude for Financial Advisors project has you represent that you are legally entitled to grant the license. When your employer has rights to intellectual property you create that includes your contributions, you also represent that one of three things is true. You have received permission to make contributions on behalf of that employer, your employer has waived those rights for your contributions to Anthropic, or your employer has executed a separate Corporate CLA with Anthropic.